**Q: First day with the Anthropic Python SDK. Is there a dedicated method for schema-checked tools, or do I use the normal messages call?**

Use the normal call. A strict tool is a dictionary in the `tools` list of `client.messages.create(...)`, with `"strict": True` at its top level:

```python
client = anthropic.Anthropic()

response = client.messages.create(
    model="claude-opus-5-6",
    max_tokens=1024,
    messages=[{"role": "user", "content": "What's the weather like in San Francisco?"}],
    tools=[{
        "name": "get_weather",
        "description": "Get the current weather in a given location",
        "strict": True,
        "input_schema": {
            "type": "object",
            "properties": {
                "location": {"type": "string"},
                "unit": {"type": "string", "enum": ["celsius", "fahrenheit"]},
            },
            "required": ["location"],
            "additionalProperties": False,
        },
    }],
)
print(response.content)
```

Python spells the booleans `True` and `False`. This enables strict tool use on the Claude API, so when the stop reason is `tool_use`, the arguments in `response.content[x].input` follow the `input_schema`.